How much a timed agent run may reach in self-hosted Claude Managed Agents is settled when the schedule is created. If an administrator signs in and sets up a weekly job, every run carries that administrator's identity, yet it reaches no further than the defaults of the `user` role. Runs with administrator-level access come from creating the scheduled deployment with the server API key instead of a personal sign-in.